**Withheld members look like members with nothing saved**

Withheld instructions are `conversation_preferences` and `cowork_global_instructions` values that the Claude Compliance API user preferences endpoint (beta, Claude Enterprise organizations only) does not return because of a member's domain claim or personal-data move. The endpoint handles such a member as having no instructions, and saving new ones later changes nothing. The default response omits the member; `include_unset=true` shows the member with both values `null`. Nothing in the response separates withheld from never set, so neither absence nor `null` proves that the member lacks instructions.